After an hour of toggling options and watching the output change, Tomás, a mobile developer, felt that he had seen an agent work but had not designed one. He wanted to make the choices himself.

What he had finished was the guided demo in Anthropic's Agent SDK workshop, the `01-guided-demo` part of the `anthropics/agent-sdk-workshop` repository. It is a tour: you flip a switch and watch what happens. The part that he needs next is `02-breakouts`, a set of exercises that work more like Lego assembly. There he receives a box of pre-built components, tools and sub-agents, and decides for himself which ones to combine and how to instruct the agent that results. To start, he picks a breakout by use case, edits its `config.py`, and runs `./workshop breakout <name>`.